**Our build runner has no human sitting at it, so how is it supposed to do `ant auth login` for Claude Admin API calls?**

It shouldn't use that command. `ant auth login` is an interactive sign-in. For CI and other non-interactive workloads, mint the `org:admin` access token with Workload Identity Federation (WIF) and send it in the `authorization: Bearer` header.

Copying a token from your own shell into the runner is a poor substitute, because a token exported to `ANTHROPIC_AUTH_TOKEN` is short-lived and nothing renews it there. An Admin API key doesn't cover every job either: the service-account, federation-issuer and federation-rule endpoints accept only an `org:admin` access token, as do sensitive actions in a Claude Console organization by default.